Nothing Claude asks for reaches your driver until it has passed the checks you configured. Say Claude issues a `navigate` call: the SDK applies your URL policy or your approval callback, and forwards the call to the driver only if it passes. The driver, which operates the browser or desktop, returns its output, and the SDK turns that output into the `tool_result`. This ordering applies to the browser and computer toolsets, beta features of Anthropic's Python and TypeScript SDKs.